While wiring Claude into an inventory dashboard, a Java developer accepts the IDE's first auto-import suggestion for the request parameters class. The name looks right, yet the call rejects the object as the wrong type.

The cause is a shared name. The Anthropic Java SDK defines `MessageCreateParams` twice: once in `com.anthropic.models.messages` and once in `com.anthropic.models.beta.messages`. The beta version has no `Beta` prefix, unlike `BetaMessage`, so only the import line reveals which one a file is using.

The rule is to import the class that matches the client path being called. For `client.messages()`, the non-beta path:

```java
import com.anthropic.models.messages.MessageCreateParams;
```

For `client.beta().messages()`, the beta path:

```java
import com.anthropic.models.beta.messages.MessageCreateParams;
```

The dashboard calls `client.messages()` and the IDE had picked the beta class, so replacing that import with the first line fixes the mismatch.